Some Stripe developers wanted a capable AI assistant but did not want to change editors or leave the command-line workflows they already used. Stripe had made six different coding assistants available so that engineers could find tools matching their individual ways of working. Among this group of command-line users, Anthropic's customer case study reports, the tool that found its niche was Claude Code.